Some multi-agent pipelines have no fixed order of steps, because what happens next depends on which events occur, and the set of agents is expected to keep expanding. With more agents and more complicated interactions, coordinating them directly becomes hard. For systems with these traits, Anthropic's April 10, 2026 guidance on multi-agent coordination recommends a shared publish/subscribe layer between the agents, the pattern known as the message bus.